**I've set up plenty of React Native projects, but for this Zoom Video SDK app the CLI insists it can't find the Android SDK or adb. What does the Zoom plugin suggest?**

The Zoom plugin for Claude gives two steps in its React Native Video SDK troubleshooting guide for an Android SDK or adb (Android Debug Bridge) that the React Native CLI does not detect.

One is to add the file `android/local.properties` with a valid `sdk.dir`. The other is to make sure that `ANDROID_HOME`, `ANDROID_SDK_ROOT` and PATH, with `platform-tools` on it, are set. The guide is specific about where: they must be set in the shell that runs this command.

```
react-native run-android
```

Check the variables in that shell, not just in another terminal window.